**If a user walks away mid-chat, how long does the abandoned message thread hang around on Anthropic's side, and in what form?**

It is deleted no more than 1 hour after the thread's last use. Until then, a Claude message thread (a `/v1/messages` request with `thread`) holds the conversation, the system prompt and the tools in memory, encrypted under a server-managed key. None of it is written to durable storage.

The short lifetime doesn't make the feature eligible for special arrangements. Message threads are marked "No" for zero data retention (Legacy ZDR and Enterprise Frontier Safeguards, or EFS ZDR, in beta) and "No" for HIPAA readiness. Under either ZDR arrangement, some requests that include `thread` are blocked with a `400` `thread_unsupported_request` error.